A freelancer put a line in her project's settings so that Claude Code would start without asking permission for each action. After updating, the line seems to do nothing.

Since Claude Code 2.1.257, this value is ignored when it appears in either project-level file, `.claude/settings.json` or `.claude/settings.local.json`:

```
defaultMode: "bypassPermissions"
```

`defaultMode` sets the permission mode that a session starts in, and `"bypassPermissions"` is now treated the way `"auto"` is in those two files: it has no effect there. She has three ways to get the mode back. She can set it in her user settings, it can be set in managed settings, or she can pass the `--permission-mode` flag when she launches Claude Code. Editing the files under `.claude/` in the project will not turn it on.